**Notion `ntn_` integration tokens in Claude Managed Agents**

A Notion `ntn_` integration token authenticates requests to Notion's REST API. It will not work as a vault credential for the Notion MCP (Model Context Protocol) server in Claude Managed Agents. A vault is the store from which Anthropic injects a token when an agent connects to an MCP server, and hosted servers like `mcp.notion.com` typically expect an OAuth bearer token there. Notion's REST authentication and its MCP authentication are distinct systems.